**A settings form with almost nothing to set**

An internal admin console at a solar installer lets engineers toggle Claude's capabilities. For the one that runs calculations in a sandbox, the developer has sketched a long form of options and is searching for what to put in it.

Claude's code execution tool takes two fixed fields and no additional parameters:

```json
{"type": "code_execution_20250825", "name": "code_execution"}
```

`name` must be `code_execution`, so the console can hard-code it. `type` selects the tool version, which makes it the only real choice: `code_execution_20250825`, `code_execution_20260120`, or `code_execution_20260521`. Every supported model accepts all three. On Claude Haiku 4.5, programmatic tool calling and REPL state persistence aren't available, so the two newer versions behave like `code_execution_20250825` there. The form reduces to an on/off switch and a version dropdown whose value goes into the request's `tools` list.